`client.getMediaStream()` is the Zoom Video SDK call that returns the stream on which `startVideo()` and `startAudio()` are called. The Zoom plugin's reference "Forum-Derived Top Questions (Video SDK)", in Anthropic's knowledge-work-plugins repository, says it must come only after the join:

```
await client.join(...)
stream = client.getMediaStream()
await stream.startVideo()
```

Audio is started the same way, with `await stream.startAudio()` on the returned stream.